The Taokeh connector is a listing in the Claude marketplace that links Claude to one company in Taokeh, the accounting software for Malaysian small businesses. Once connected, Claude can read that company's live books and file drafts. A person approves those drafts inside Taokeh, and the listing states the rule in four words: "Nothing posts by itself."